**Getting a hiring panel ready for its debrief**

Before a debrief meeting, a recruiter or hiring manager needs three things from a candidate's scorecards: the points on which interviewers agreed, the points on which they split, and the questions left to settle. Claude Cowork can pull those together into one brief, leaving the panel to decide whether to hire. Claude Academy teaches this roughly 10-minute HR workflow under the name interview debrief synthesis.